**The single-agent search loop works nicely, but is it the ceiling? I'd have guessed adding agents just makes everything slower.**

It isn't the ceiling, and more agents need not mean more waiting. The Async Multi-Agent Orchestration cookbook shows how an N-agent team, meaning several agents working together, can exceed the accuracy of the single-agent loop from the Claude Cookbook's agentic search notebook, and do so at lower latency. That single-agent loop is the Messages API harness that reproduces Claude's published DeepSearchQA and BrowseComp scores. The multi-agent version is the suggested variant to try once that harness is running, so turn to the orchestration cookbook if you want better accuracy or faster answers than one agent delivers.